Equal values are not allowed: with `max_tokens` at 8000, an extended thinking budget of 8000 or more makes the Claude API return a 400 `invalid_request_error`, so the budget has to stay below 8000. The parameter holding that budget is `budget_tokens`, sent as `thinking: {type: "enabled", budget_tokens: N}`. Opus 4.7, Opus 4.8, Fable 5/5.1/5.2, Claude Opus 5, Claude Opus 5.5, Claude Opus 5.6 and Claude Sonnet 5.6 reject that form with a 400 regardless of the number and take `thinking: {type: "adaptive"}` in its place.